The Agent SDK runtimes in the anthropics/commerce-agents repository pass the same static system text as the Messages API runtime, with `SKILL_TOOL_ADAPTER` added, along with the same contracts, and the SDK caches them. The hosted manifests handle the text differently: they carry it as a file named `system.md`. The script `scripts/check.py` compares that file with the builder.